**Newbie question: the token count for my image came back fine. Safe to assume Claude will take it when I send the real request?**

Not on that evidence alone. Claude's Token counting endpoint works out an image's token cost as an estimate from its dimensions, and it does so without fully processing the image. The Messages API has its own request limits, and a successful count says nothing conclusive about whether the image is within them. The same image can be counted without complaint and then be rejected when you send it to Messages. Treat the count as a cost estimate and keep handling rejections on the actual call.